Before a school district's lesson-planning assistant gets its summer upgrade, the developer writes a test checklist. Her first draft reruns the request tests only when the Claude model changes, on the assumption that a model swap is the only thing that can break a request field.

The checklist needs a second trigger. A deprecated Claude API request parameter can stop working because a new model rejects it, or because a new API version removes it for every model.

`temperature`, `top_p` and `top_k` show both paths. On API versions before `2026-10-21`, Claude 4.7 and later models and Claude Mythos Preview reject non-default values with a 400 error. API version `2026-10-21` removed the three parameters, so sending them there returns a 400 error regardless of the model. She should test on both model changes and version changes, omit these parameters, and rely on prompting.